Billing a user profile through the Claude API's Create a Message endpoint takes two matching pieces: `billing_policy.bill_to` set to `"user_profile"`, and a named profile to bill, which goes in the `anthropic-user-profile-id` header. A request that has the billing setting yet identifies no profile is rejected with status 400, and its `error.details.error_code` is `user_profile_required`.